**Q: A tutorial I'm following turns on reasoning with `budget_tokens`. I pasted it into a Fable 5.1 request and got a 400. What should I write?**

That tutorial shows the older way to enable thinking, the reasoning the model does before it answers. The manual-budget form has been removed on Fable 5/5.1/5.2, and also on Claude Opus 5.6, Claude Sonnet 5.6, Claude Opus 5.5, Claude Opus 5, Opus 4.8 and Opus 4.7. On all of these, the Claude API returns a 400 for `thinking: {type: "enabled", budget_tokens: N}`, whatever number you put in N.

Use adaptive thinking, which takes no budget field:

```json
{
  "thinking": {"type": "adaptive"}
}
```

Remove `budget_tokens` along with the `enabled` type.